# How to report failures in the approval step with Python

Three places can stop a Claude Platform OAuth authorization before a code exists: the pushed authorization request (PAR), the approval page, and the redirect back to your app. The service is in beta and might not be suitable for production use.

**Step 1: read the PAR response.** `https://auth.claude.com/v1/oauth/par` normally reports errors as JSON with `error` and `error_description`, as the token endpoint does. `invalid_request` means that a required parameter is missing or invalid. Examples are an absent `state`, an absent PKCE challenge, and a `user_profile_id` that isn't an active user profile in your organization.

**Step 2: offer a way to restart.** The `request_uri` from the PAR endpoint lasts 10 minutes and works once. For an expired or used one, `auth.claude.com` displays an error page and doesn't redirect. Make your "link" button create a new pushed request every time.

**Step 3: parse the redirect.** Errors arrive as the query parameters `error`, `error_description`, `state`, and `iss`.

```python
from urllib.parse import parse_qs, urlparse

MESSAGES = {
    "access_denied": "The request was declined, or you can't approve it.",
    "server_error": "Something failed during approval. Please try again.",
    "user_profile_already_linked": "A different link already exists.",
}

def redirect_failure(callback_url):
    query = {k: v[0] for k, v in parse_qs(urlparse(callback_url).query).items()}
    if "error" not in query:
        return None
    return {
        "message": MESSAGES.get(query["error"], "Linking failed."),
        "detail": query.get("error_description"),
        "state": query.get("state"),
        "iss": query.get("iss"),
    }
```

The `access_denied` text names both causes, because a person who declined and a person who can't approve produce the same value. `server_error` means that `auth.claude.com` failed to process the request, so the text asks for another try. Redirect errors are standard OAuth 2.0 (RFC 6749) values, except `user_profile_already_linked`.